A data engineer had a firm rule for his project: never edit the generated migration files. The rule lived in `MEMORY.md`, the file that Claude Code's auto memory uses, and he assumed that was enough to make it binding.

That is the wrong place for it now. Claude Code 2.1.348, released December 15, 2026, changed auto memory so that `MEMORY.md` is no longer presented to Claude as instructions it must follow exactly. Strict rules belong in `CLAUDE.md`.

He should read through `MEMORY.md`, pick out anything that is a hard requirement, and move it to `CLAUDE.md` as a line such as:

```
Never edit the generated migration files.
```

Background notes that do not need exact compliance can stay in auto memory.